Argo CD's automated sync conflicts with a Kubernetes restore of self-hosted Claude Managed Agents, as does the same feature in any tool that manages your deployment. It can undo the changes you make and restart the components you stop. Turn it off before you begin stopping things for the database swap. Two conditions must hold before you turn it back on: everything runs again, and the tool's source matches what you deployed.